**Is it true that trust and safety played a part in GitLab picking Anthropic?**

It is. Anthropic's case study on GitLab's adoption of Claude Enterprise says GitLab was impressed with Anthropic's commitment to data privacy and user protections. Taylor McCaslin, GitLab's product lead for AI and ML tech, put it this way: "We agree with Anthropic's focus on alignment, trust, and safety, that all felt incredibly aligned and ready for business at scale." Those values were one part of the choice; the case study also credits Claude's capabilities and communication style with influencing GitLab's move to the Claude Enterprise plan.